**Some of my scanned pages are in German. Will OCR in the Claude Managed Agents cloud sandbox handle them, and what else is there for PDFs?**

Check the language first. The cloud sandbox in Claude Managed Agents (beta) includes `tesseract` for optical character recognition (OCR), and it comes with English language data, so don't count on the pre-installed setup for German text.

For working with PDF files, the sandbox has the Poppler utilities `pdftotext` and `pdftoppm`, along with `qpdf`. For typesetting it has TeX Live, which supplies `pdflatex`, `xelatex` and `latexmk`. The agent can call any of these without installing them. They are part of `cloud` environments; a self-hosted sandbox has only the tools your worker provides.